A maintainer looking into a reported vulnerability can use a way to reproduce it, an account of what it is, and a possible fix. Anthropic's free scanning service for eligible open-source projects supplies the first two in each report, as a self-contained reproducer and an explanation of the vulnerability, and adds a candidate patch when one exists. These are the contents of a report from OSS Scanner, the opt-in service announced on Oct 8, 2026.